**Separate identity provider (PKCE) mode and inference authentication**

The separate identity provider (PKCE) mode authenticates Claude Desktop to a bootstrap server, an organization-hosted HTTPS endpoint that returns each user's configuration as JSON. In this mode, authentication for inference is independent of the bootstrap sign-in. How the app authenticates for inference depends on what the bootstrap response provisions: gateway SSO, Google Cloud's Agent Platform, Amazon Bedrock, Microsoft Foundry, Claude Platform on AWS, or Claude Models on Google Cloud (Anthropic managed).